Discern is the second step of the Description-Discernment loop in Claude Academy's AI Fluency Framework, and it judges the quality of what Claude returns in three ways. Product Discernment evaluates the output itself. Process Discernment assesses how Claude approached the task. Performance Discernment considers whether Claude's behavior is the most helpful for what the person needs. The findings feed the next step, Refine.